**Remote Control or a cloud session: which to choose**

Claude Code Remote Control, which runs the session on your machine, is the right choice when you're in the middle of local work and want to keep going from another device. Your computer has to stay on and the `claude` process has to keep running. A Claude Code cloud session, which runs on cloud infrastructure, fits three other cases: starting a task without any local setup, working on a repo you don't have cloned, or running multiple tasks in parallel.